The legacy memory from chats experience is the earlier form of Claude's memory, still used by a small number of Team and Enterprise organizations. It applies to chats on the web, Claude Desktop and Claude Mobile, and is not currently available for Cowork. A user who sees Memory in Settings > Capabilities has legacy memory, whereas a user who sees Settings > Memory has the new memory experience.